Deciding that a support ticket classifier built on Claude can go to production takes two things prepared in advance. One is a set of success criteria with thresholds, and the other is a collection of test cases to run. Measuring the classifier's performance on those cases and comparing it with the criteria is the evaluation step of ticket routing.